**Q: My team is deciding between plain tool use and MCP for our Claude app. Claude ends up calling tools either way, right? So what really changes for us?**

Right, both approaches involve Claude using tools. What changes is how much you author. With direct tool use, you write everything yourself: every tool schema and every function. With the Model Context Protocol (MCP), MCP Servers provide those schemas and functions already defined, which dramatically reduces the development work on your end. For an app that answers questions about GitHub data, direct tool use means your team writes a schema and function for each supported operation, while MCP means connecting to a GitHub MCP Server that has the tools implemented.